A platform engineer worries that an unattended coding agent will circle the same bug for hours, and she wants a defined point at which it steps back. The 15-Minute Rule in the Debugging Guide of the archived `anthropics/riv2025-long-horizon-coding-agent-demo` repository sets that point. If stuck for 15 minutes, the demo's agent takes three actions.

It starts with a Think tool checkpoint, a written reconsideration:

```
[Think]: "I've tried X, Y, Z. Let me reconsider:
- Assumptions I'm making?
- What haven't I checked?
- Can I simplify the problem?
- Should I try a different approach?"
```

Next comes a git checkpoint, since the guide calls git a safety net:

```bash
git add .
git commit -m "WIP: Debugging [issue]"
```

Finally, the agent considers an alternative approach: implementing the feature differently, finding a simpler solution, or working around the issue temporarily.